Suppose a team upgrades to the newest Anthropic SDK, and its calls to Claude Opus 4.6 on the `bedrock-runtime` endpoint of Amazon Bedrock begin returning 400 errors. One possible cause is the API version that the newest SDK sends by default, on Bedrock as elsewhere. Claude models numbered 4.6 or lower lack support for that version on Bedrock. The version in question is `2026-10-21`.